Mei has finished a bug fix in a repository at `git.example.com`, her employer's own GitLab server, and wants Claude to commit it, push it, and open the merge request for the first time.

The `/ship` command in the Claude Code CLI (v2.1.348 or later) can connect a self-hosted GitLab or Bitbucket Data Center server. The server will receive Mei's saved password or token, so it must be one she trusts. Connecting doesn't work with a Claude API key, a cloud provider, a Claude apps gateway, or a HIPAA-ready organization.

She gets her change ready first, stashing files that don't belong, because `/ship` continues to the commit and push. Then she types the repository page's address:

```
/ship https://git.example.com/team/app
```

When Claude Code asks about the server, she selects **Yes**. The preselected answer skips `/ship`'s own commit and push, so it isn't the one to accept.